The MagicSchool Connector, which lets educators save teaching content from Claude into MagicSchool, places imported content in the user's MagicSchool Resource Library. Once stored, that content falls under MagicSchool's normal retention and privacy policies. According to the connector's Claude marketplace listing (MagicSchool AI), the treatment is the same as if the user had saved the content manually in MagicSchool.